**Q: We spent months on our templates. I've heard Claude picks up existing formatting in Office files and can change one section while leaving the others alone. True?**

True, according to Anthropic. Claude for Microsoft 365, which puts Claude inside Excel, PowerPoint, Word, and Outlook, inherits four kinds of formatting rules from your files: heading styles, slide masters, formula conventions, and numbering. You can also edit one section without disturbing the rest. In practice, Claude for Word drafts sections in your heading styles and keeps numbering intact, Claude for PowerPoint builds slides in your template, and Claude for Excel updates assumptions without breaking formulas.